**Some batch results came back `errored`, all with linked invoices**

*Message batch on the Claude API. The requests that pointed to invoice PDFs by link failed. Pattern or coincidence?*

It's worth checking one setting first. Ask an organization admin whether **Allow images and PDFs by URL** is turned off on the **Capabilities** page of the Claude Console. While it's off, every request in a message batch that includes an image or PDF with a `url` source finishes with an `errored` result.

To get those invoices processed, resubmit them with base64-encoded data or with a `file_id` from the Files API, since both source types still work. If the admin re-enables the setting instead, the change can take up to an hour to apply.